**Example prompt: checking a dev server for console errors**

*Question:* Need a sample prompt. Claude Code VS Code extension, local dev server, want console errors checked.

*Answer:* With the Claude in Chrome prerequisites met, enter this in the prompt box:

```text
@browser go to localhost:3000 and check the console for errors
```

The `@browser` prefix gives Claude a task in your Chrome browser, and the rest of the line describes that task: visit the local dev server and look through the console for errors. `localhost:3000` is only the example's address, so replace it with the address your own app runs on. Claude opens new tabs for browser tasks like this one.